A wedding invitation has left Devon, a high school chemistry teacher, with two questions about lodging. The couple recommended one particular hotel, and he wants to know what its cheapest room costs. He also suspects that somewhere else in the same city might be better value.

Both questions fit the Super.com integration for Claude, which brings Super.com hotel deals into Claude. It supports two kinds of request: a user can ask for the cheapest room at a specific hotel, or compare prices across an entire city to find the best value. Devon can first name the recommended hotel and ask Claude for its lowest-priced room. He can then name the city and ask for a price comparison across its hotels. The narrow request tells him what the couple's pick would cost, and the citywide one shows how other hotels are priced.